`microsoft-google-import-check` plans and checks an import from Google Ads into Microsoft Advertising. The skill ships in Microsoft Ads Skills by PaidSync.ai, a plugin listed in the Claude marketplace. It covers what comes over under the options chosen, namely goals, audiences, account negatives and URL settings, and it also identifies the settings to recheck once the import is done.